**Q: Need an event that shows up in two systems for the Claude for Manufacturing clock check. Suggestions?**

The offset self-check in the plugin's onboarding skill compares one event's timestamps across two systems to test the declared timezones. Its reference file, `time-config.md`, offers three candidates:

- A production work order whose completion timestamp appears in both the ERP and the MES export.
- A downtime event found in both the maintenance record and the historian window.
- A shipment that appears in both the ERP and the planning export.

One such event is what the procedure calls for. Claude converts both timestamps into a single zone and compares them.